**Creating meetings and tracking their events as two jobs**

Sending REST calls to create or update a Zoom meeting is one kind of work; receiving Zoom's webhooks and projecting them asynchronously into meeting state is another. The Zoom plugin's reference on distributed meeting creation, found in the GitHub repository anthropics/knowledge-work-plugins, keeps these apart and gives each a name. Meeting creation and update over REST belongs to the command plane, while webhook ingestion and async projection belong to the event plane. The reference calls this split separation of planes.